**Troubleshooting: a request is denied although the IAM verb looks right**

*Applies to Claude Platform on AWS, where each API route requires an IAM action prefixed with `aws-external-anthropic:`.*

**A principal with `CreateSkill` cannot add a skill version.** `POST /v1/skills/{id}/versions` is authorized by `UpdateSkill`. Removing a version with `DELETE /v1/skills/{id}/versions/{version}` also takes `UpdateSkill`, so adding `DeleteSkill` does not fix that call.

**A principal with `Create*` or `Delete*` cannot add or remove an external key.** These routes use other verbs. `POST /v1/organizations/external_keys` requires `RegisterKey`, and `DELETE /v1/organizations/external_keys/{id}` requires `DisableKey`. The rest are `ListKeys` for `GET` on the collection, `GetKey` for `GET /{id}` and `UpdateKey` for `POST /{id}`. CloudTrail classifies all five as Management (control-plane) events.

**A principal with `Get*` and `List*` cannot read compliance review routes.** Those `GET` routes need `Reveal` actions, which neither wildcard matches. Grant `RevealAccountComplianceReviewCases` for `/v1/compliance/review/cases` and `/v1/compliance/review/cases/{id}`, `RevealAccountComplianceReviewNotices` for `/v1/compliance/review/notices`, and `RevealAccountComplianceReviewItem` for `/v1/compliance/review/items/{id}`.

**A principal that manages user profiles cannot call the enrollment URL route.** `POST /v1/user_profiles/{id}/enrollment_url` has a dedicated action, `CreateUserProfileEnrollmentUrl`. It is not covered by `CreateUserProfile` (`POST /v1/user_profiles`), `ListUserProfiles` (`GET /v1/user_profiles`), or by `GetUserProfile`, `UpdateUserProfile` and `DeleteUserProfile`, which authorize `GET`, `POST` and `DELETE` on `/v1/user_profiles/{id}`. All six user profile actions are CloudTrail Data (data-plane) events.

**The request carries an `anthropic-beta` header.** The header is not the cause: each action also authorizes the beta variants of its routes.